**What is lost when a Claude Managed Agents session is removed**

Download any file the agent generated before removing its session, since session-produced files disappear along with the record, the events and the sandbox. Your own uploads are safe, as are agents, environments, skills, vaults and memory stores. If the aim is only to stop further events while keeping the history, there is a milder choice. Both choices are refused while the status is `running`. In Claude Managed Agents, the milder operation is archive and the destructive one is delete.